Reuse of repeated context was switched on for a freight-quote assistant, yet the bill went up and the `usage` fields show zero cache reads. The code builds its system prompt by putting "Quote 14 of 60, queue time 3 min" on the first line.

That line is the cause. Prompt caching on the Claude API reuses a stored prefix of the prompt, and text that changes at the very front leaves nothing to match. In Anthropic's August 18, 2026 test on Claude Sonnet 5 with the 5-minute cache, a 25-token status line at the front of the system prompt made a 20-issue triage run cost $4.24 USD on average, ranging from $4.12 to $4.47 USD over three runs. Nothing was read from the cache, and the cost exceeded the same job with caching off.

Move the line to the end of the newest user turn, after the last cache breakpoint.